**From a Slack bug report to a pull request**

A bug that someone describes in Slack can be turned into a pull request by Claude Code: mentioning `@Claude` with the report in team chat brings a pull request in return. This route has a plan condition, since it is offered on Team and Enterprise plans. The recommended option for sending Slack bug reports to pull requests is named Claude Tag.